Between meetings, a plant general manager types "can you connect our ERP and MES?" and has two minutes to read the answer. For a plan or "can you connect X" request like this, Step 4 of the custom-connector skill in Claude for Manufacturing puts the decision first and fixes the order of the reply. It opens with the recommendation for each system in plain words, why, and that it is conditional on what is still open. Connection status follows: nothing is connected, what this run confirmed, and each open condition. Then come three first questions labelled with who answers each, a short comparison of manual, export and API, and the location of the saved connection plan. The reply has no tier-by-tier walk, runs about 250 words before the comparison table, and never claims a check the plan does not show.